**Pre-release checklist: shipping new tool descriptions while conversations are still open**

A team has rewritten the description of its `search_database` tool and wants to deploy it. Many multi-turn Claude API conversations are in progress, and each request resends the history together with the `tools` array. Answer these questions before the deploy.

**Does the deploy alter `tools[]` for open conversations?** If every request reads tool text from the latest build, it does. The edit restarts the prompt cache and invalidates the thinking blocks Claude produced in earlier turns.

**Which model serves those conversations?** On Claude Opus 5.6, Claude Sonnet 5.6, Claude Fable 5.2 and Claude Mythos 5.2, returning the invalidated thinking blocks yields a 400 on every account. The same error is possible on other models that run the check.

**Is beta `inline-tools-2026-09-15` an option?** It covers the Claude API, Claude Platform on AWS, Claude Models on Google Cloud (Anthropic managed) and Microsoft Foundry, on models that support mid-conversation tool changes (Claude Sonnet 5 does not). With it, leave `tools[]` alone and append a system-role message with a `tool_addition` block whose `tool` is `{"type": "tool_definition", "definition": {...}}`. The revised `search_database` definition applies from that message forward. The computer use and browser use tools are excluded from this form during the beta.

**What happens without that beta?** No content block can then redefine a tool under the same name. The other current header, `mid-conversation-tool-changes-2026-07-01`, works by reference, adding or removing tools already declared in `tools[]`. It is the only one on Bedrock Mantle and Vertex. Keep the tool text each open conversation started with, resend it unchanged, and give the new description to new conversations only.